**Where does a skill's output end up in a Claude Agent SDK run, and can I see anywhere that the session knows about my skill?**

Look at two messages in the stream. A successful skill run ends with a result message whose subtype is `success`, and its text carries what the skill produced. For a `security-check` skill that scans code for vulnerabilities, the text contains the findings. Run against a small Express app with seeded issues, one such result began like this:

```text
**Security scan of `app.js` — 4 findings (most severe first):**
```

For the second part of your question, check the init message. Its `slash_commands` array includes the skill's name. A skill is a `SKILL.md` file that you can dispatch by sending `/<name>` as the prompt.